**My Claude Code user settings have a `pluginConfigs` entry for `agents-md@builtin`, but a colleague's says `cc-plugin-agents-md@builtin`. Is mine dead after upgrading?**

Yours still works. Both IDs refer to the built-in plugin behind the Project instructions setting, which controls whether Claude Code reads `AGENTS.md` files. Before Claude Code v2.1.285, that plugin's ID was `agents-md@builtin`; its ID now is `cc-plugin-agents-md@builtin`, which is what your colleague has. Later versions of Claude Code read a `pluginConfigs` entry under either ID, so the upgrade doesn't force you to rename anything. With the current ID, the setting's path is `pluginConfigs["cc-plugin-agents-md@builtin"].options.instructionFiles`.